**Where do shell commands run in Claude Managed Agents?**

*Where does my agent's `bash` execute, and what constrains it?*

In Claude Managed Agents (beta), `bash` and the file tools execute in the sandbox. If you use a cloud environment, each session receives its own isolated Linux container.

Three things limit these tools: the environment's networking, the agent's tool set, and permission policies. This placement differs from other parts of the system. The agent loop, `web_search` and `web_fetch` run on Anthropic's servers, and custom tools run in your application, so the container holds the shell and file work while those parts run elsewhere.